To compare against the baseline, which was the support-desk system as it started, the version with returns folded into the main agent was run on 2026-10-08 using the setting `KIT_MODEL=claude-opus-5` and the flag `--reps 2`. This variant is labelled v1 in the recorded example run of anthropics/single-agent-loop-kit, an Anthropic repository on GitHub, and the work sat on the branch named `fold-returns`.